A Claude Code conversation that compacts near 400K tokens on Opus 4.7 or later, or at 200K on Sonnet 4.6 or Opus 4.6 without extended context, is following the defaults that apply when no auto-compact window is set. The 400K figure, which can be later in some cases, also covers the other current native 1M models: the Fable models, Sonnet 5 and later, and Haiku 5.5. Outside such exceptions, compaction waits until the model's context limit, though a cloud session may compact earlier. These values are Claude Code's default auto-compact thresholds.